Marta runs a small online shop that sells handmade ceramics. She handles the website herself, and she wants Claude's help in making sense of how her site is doing in Google search. She goes looking for an add-on built for that job.

The Claude marketplace lists a plugin called Google Search Console by PaidSync.ai. Its listing describes it as a set of Google Search Console skills for site owners and SEOs, meaning people who work on search engine optimization. Marta owns her site, so she belongs to the first of those two groups. A consultant she might hire to improve her rankings would belong to the second. To find it, she looks in the plugins area of the Claude marketplace under the name Google Search Console by PaidSync.ai.